**Q: I lead a team that has started using Claude, and people seem nervous about admitting it. As long as the work gets done, does that matter?**

It does matter. Transparency about AI use is key for an organization that wants to become fluent with AI. If disclosing AI use feels scary, your environment is unlikely to be conducive to transformation. When disclosure feels risky, people either stop using AI or stop being honest about it, and both outcomes are worse than transparent use. A visible first move is to put an AI diligence statement on your own deliverables. This is a note that acknowledges what AI did in the work and takes responsibility for the result, and coming from a manager it signals that disclosure is a professional norm.